Before approving a new tool for her engineering group, an IT administrator wants an inventory of what it brings along. Her colleagues have asked for the incident.io plugin for Claude, and she would like to know its parts.

The marketplace listing names six skills and one hook. A skill here is a packaged capability for a particular kind of task. The architecture skill answers questions about the organisation's systems, and architecture-author writes and maintains the docs describing them. The catalog skill covers the organisation's catalog in incident.io. The doctor skill reviews the health of plugins, skills and connections without fixing anything itself. The extensions skill sets up, explains and troubleshoots incident.io extensions, and incidents reads and changes incidents. The hook is SessionStart, which runs when a session starts. The plugin also bundles the official incident.io MCP server.